A pull request at a property-management software company adds a startup call that preloads the prompt for four features. The call is a Claude API prompt cache pre-warm, a `max_tokens: 0` request that writes the shared prompt prefix before real traffic. The reviewer rejects all four, each for a different reason.

- The repair-request chat is busy continuously, with requests no more than the TTL (the cache entry's lifetime) apart. The first real request warms the cache, so a warm call is a pure extra write.
- The subject-line generator has a small prefix, possibly below the cacheable minimum, and the cold-write penalty is negligible.
- The listing writer builds a different prefix for every request, leaving nothing shared to warm.
- The building guide would warm hundreds of distinct prefixes speculatively. Each is a ~1.25× write, and the cost can exceed the latency saved.